**Two ways a publish step gets blocked**

A publishing job can stall because of size or because of state. Size trouble starts above 200 MB of request body for uploads and above 32 MB for marketplace validation; the Plugins API for Claude Enterprise answers with `413`. State trouble covers a conflicting upload still underway, a name already in use, and a version whose `content_scan` still shows `processing`. Those three share status `409`.